Session budgets matter once a Claude Managed Agents (beta) agent has dynamic workflows turned on. A workflow is a program that runs many agents in phases, and every one of those agents consumes tokens, which adds to the cost of the session. Set a budget on each such session and give the amount in cents: "500" stands for $5. Workflows default to enabled on the `multiagent_20261001` type (not accepted on Amazon Bedrock), so the advice also applies to an agent created without a `workflows` member.